**Support article: "What happened to Dispatch in Claude Cowork"**

"What happened to Dispatch in Claude Cowork" is a Claude support article located at https://support.claude.com/en/articles/13947068. It addresses people who used Dispatch, the retired limited beta that let them message Claude from a phone and have it work on their computer. The article covers two topics: how to keep Dispatch memory and chats, and where to work next. The first topic matters because memory and chats from Dispatch don't move unless the user chooses to move them.